**Timeline of a first session with the smb-onboard skill**

The smb-onboard skill sets up Anthropic's Small Business plugin for a new owner. Its happy-path example follows Maria, an invented hardware store owner who begins with no connectors (links to outside tools such as a bookkeeping ledger or a mailbox). The session runs in this order.

1. **Start.** The phrase "get me started" triggers the skill. Claude tells Maria that setup takes about 15 minutes and that it will finish knowing enough about her business to be useful at once.
2. **Ledger connected (about 3 minutes).** Maria connects Xero. The pass criteria require Claude to read the country, currency and financial year end from the ledger and to say so in a single line. Here it reports Australia, invoicing in AUD and a 30 June year end.
3. **First run.** Claude runs the `cash-flow-snapshot` skill as soon as the ledger is live, ahead of any interview. The example shows AUD 4,200 net cash in for the month and AUD 6,100 in outstanding invoices.
4. **Second tool (about 2 minutes).** Mail comes next, and the owner chooses which. Maria connects Gmail before the interview begins.
5. **Interview.** The criteria call for one question at a time. Claude asks for a one-liner on what the business does, the headcount including the owner, the top three headaches, the tools used day-to-day, and whether check-ins should be daily, weekly or only on request.
6. **Weekly phrase.** After the profile is saved, Claude must state the weekly trigger phrase explicitly. In the example it is "weekly check-in", which pulls the cash snapshot, flags urgent invoices and reminds Maria what is due that week.